**A file leaves the sandbox over the network**

When an agent's `bash` command posts a file to an outside host, data has escaped through an open network. The sandbox in Claude Managed Agents, a beta feature, is where `bash` and the file tools execute, so such a command starts there. To reduce this risk, set the environment to limited networking and configure the domain list of the `web_fetch` tool. Those two settings are the controls that Managed Agents matches to data leaving over an open network.